**Optional headers of Create Action URL**

The Create Action URL endpoint (`POST /v1/user_profiles/{user_profile_id}/action_urls`) in the Claude API's beta user profiles API accepts three headers that are marked optional:

- `anthropic-version`, a string
- `anthropic-beta`, an array of `AnthropicBeta` values
- `anthropic-workspace-id`, a string

The example curl request for this endpoint sets `anthropic-version: 2026-10-21` and leaves the other two out.